**We're still choosing which model runs our coding agent. Does that decision affect whether we can audit the advisor's suggestions later?**

It does, so check before you commit. In the Messages API advisor tool (beta), the model running your agent is the executor, and it can only be paired with advisor models it accepts. Your application can read advice only when the advisor returns plaintext, as `claude-opus-4-8` does, and that plaintext advisor also has to be valid for your executor.

Some executors accept nothing but advisors that return encrypted advice. With one of those, every successful result is an `advisor_redacted_result`, which the executor can use and your code can't read. If reading the plans matters, confirm that your candidate executor pairs with a plaintext advisor before building around it.